**A missing bucket or object in a Bedrock Managed Agents session**

When a mount points at an S3 bucket that does not exist, or a copy names an object that does not exist, tools in the session's sandbox stay unavailable until a successful sandbox start. The beta Managed Agents API on Amazon Bedrock covers both the absent bucket and the absent object with one error type. Among the session's events, look for a `session.error` whose error `type` is `s3_not_found_error`.